**How many spec revisions does a Tier 1 MCP SDK have to keep supporting? I assumed the deprecation SEP set that number.**

It didn't. SEP-2596, the Model Context Protocol's feature lifecycle and deprecation policy (created 2026-04-17), governs how individual features inside the specification are retired. How long a Tier 1 SDK must keep supporting a whole specification *revision* is a different question, and SEP-2596 left it open. The topic came up at the NYC maintainer meeting of March 31, 2026, and the SEP placed that policy in an amendment to SEP-1730, the SDK tiering system. It recommended pursuing that amendment alongside SEP-2596. Since SEP-2596 is a Final historical record, check the current specification and changelog for anything decided afterward.